Searching for safety test results under the name "Mythos 5.1" alone, a developer on a code-auditing product keeps landing on a document whose title also mentions Fable. She assumes that it is the wrong report and that a Mythos-only version must exist somewhere else.

She has the right document. Anthropic publishes the safety evaluations for Claude Mythos 5.1 in a joint system card with Claude Fable 5.1, at https://www.anthropic.com/claude-fable-5-1-mythos-5-1-system-card. This system card is the report that holds the safety evaluations and deployment decisions for both models.

The two names refer to closely tied offerings on Claude Platform. Claude Mythos 5.1 is the same model as Claude Fable 5.1, with the same specifications and pricing, but it is available only to organizations verified through Anthropic's verification programs. To read how Claude Mythos 5.1 was evaluated for safety, she opens the joint card.